**A dedicated project for Claude's workload identity pool (Claude Tag)**

A dedicated project is a Google Cloud project that holds Claude's workload identity pool and no other pools. It limits the reach of the VPC Service Controls ingress rule that a Claude Tag Google Cloud identity connection needs for its token exchange at `sts.googleapis.com`. That rule has to allow any identity, and it covers every pool in the pool's project. With Claude's pool alone in its project, other pools stay outside the rule. The pool's project doesn't have to own the resources Claude uses.